**What should I tell Anthropic about our other program enrollments before requesting Enterprise Frontier Safeguards?**

List the Anthropic access programs that your organizations use, and give that list to your Anthropic account team or to Anthropic support (https://support.claude.com/en/articles/9015913-how-to-get-support). The reason is that Enterprise Frontier Safeguards (EFS), which is in beta and available on Claude Platform on AWS, can't be combined with some of those programs. One is known to be compatible: the Cyber Verification Program can be used alongside EFS. For any other program, don't assume it fits or conflicts; name it when you report.